`claude self-hosted-runner --help` checks whether a host is ready to act as a runner, the process that executes cloud sessions in a Claude Code self-hosted environment (public beta on Team and Enterprise plans).

```bash
claude self-hosted-runner --help
```

A ready host prints the runner's usage text, with flags such as `--environment-secret-file`. A version older than 2.1.224 prints the general `claude --help` output instead. In that case, update Claude Code, or rebuild the container image with version 2.1.224 or later if `claude` runs from one.